A translator named Yuki receives a text file from her project lead with steps for reformatting a glossary. She attaches it in Claude Desktop, sends it with no comment, and is surprised that Claude asks whether she wants those steps carried out.

This is expected with Unified Claude in Claude Desktop on a third-party platform (3P), version 20.10192.0 or later. When a user attaches a text file without saying what to do with it, and the file contains instructions, Claude usually asks the user before it follows them.

To skip the question, Yuki states her intent in the message itself. Next time she attaches the file and writes, "Follow the instructions in the attached file." Saying so in the message is how a user has Claude follow the instructions right away.